Luis, a product manager at a grocery-delivery company, has been asked to keep colleagues informed while order tracking is broken. His first message said only that the team was looking into it, and a dozen people replied with questions.

The incident-response skill in Anthropic's Engineering plugin gives short guidance for these messages: "Provide clear, factual updates at regular cadence." Cadence here means the updates arrive on a steady rhythm. Each update includes four things: what's happening, who's affected, what the team is doing, and when the next update is.

Luis's first message named neither the affected people nor a time for more news. A rewritten one says that order tracking is failing, names the customers who see the problem, describes the work under way, and states when he will post again. The skill's mode for posting one is `/incident-response update [status]`.